**Q: I'm new to the Claude API and trying to fetch an eligibility list file. A colleague said I need some special opt-in header. Which one, and is it really required?**

Yes, it is required. The Download Eligibility List endpoint (`GET /v1/user_profiles/eligibility_lists/{eligibility_list_id}/content`) is in beta, so every request must send `platform-efs-attestation-2026-11-05` in the `anthropic-beta` header. With curl, that is this flag:

```bash
-H 'anthropic-beta: platform-efs-attestation-2026-11-05'
```

The same value is sent whether you call the Claude API directly, Claude Platform on AWS, or the Anthropic-managed offering on Google Cloud. Sending the header does not replace approval: only platforms that Anthropic has approved for this endpoint can call it.